**Async status belongs to the call, not to the response**

Parallel tool use on the Claude API means that a single response from Claude contains several tool calls. Async tools is the feature that lets an application answer a slow call immediately and deliver the tool's real output when it is ready. The two features combine: among the calls of one response, some can be async while the rest are answered in the usual way. Async tools require a model that supports them and a tool loop that the application runs itself.

The combination works because the choice is recorded on each `tool_result` block. A call becomes async when its first result has `"status": "running"`, which is called a running result. That call then accepts more results. A first result without `status` is final, whatever its `content` says, so its call accepts no late results. The application places the running result and the answers to the response's other calls in the same message.

Eligibility is also judged per call. Only a call to a custom tool that the request defines can be async. Suppose a research agent's response calls a custom `index_archive` tool that takes minutes and also calls the bash tool. The indexing call can receive a running result. The bash call can't, because bash is an Anthropic-schema client tool. Calls to server tools, MCP connector tools and the wait tool are excluded too.

One requirement applies to the whole request. Once `messages` contain a running result or a late result, `tools` must have an entry for the wait tool, which gives Claude a way to wait for a result:

```json
{ "type": "wait_20261101", "name": "wait", "max_wait_seconds": 600 }
```

The entry stays required even after every call has ended.